A touring theatre company set up a locked-down Slack channel for one production. There, Claude's calls to the box-office system arrive with no login, although the same calls are authenticated in every other channel of the workspace.

The likely cause is channel-only access in Claude Tag. The login is a credential stored in a Bundle attached to the workspace, and a channel with channel-only access can't use credentials from its workspace or from any wider level, such as Slack defaults or the organization.

An allow entry explains why the calls still leave. Usually a request that matches both an allow entry and a credential gets the credential, but in channels like this one it can go out without it. Avoid allow entries for requests that a credential already matches. This behavior applies in Anthropic-hosted environments; the Claude Tag API is in beta for Claude Enterprise organizations.